# Questions and answers on diligence-issue-extraction

*These answers cover the diligence-issue-extraction skill, which belongs to the corporate-legal plugin in Anthropic's claude-for-legal repository and reviews virtual data room (VDR) documents for a deal.*

**What does it look for in employment files?** Severance triggered by a change of control (the parachute cost), the risk of losing key employees, pending employment litigation, and contractors who look like employees, which it calls classification risk.

**And in litigation files?** Pending matters and their reserves, threatened claims, regulatory inquiries, and pattern litigation, with consumer class actions as the example.

**What if research on an employment classification test comes back thin?** The skill tells Claude to report what the configured legal research tool found and stop, not to supplement from the web or model knowledge without asking. The user picks among broadening the query, trying another research tool, searching the web (tagged `[web search — verify]`), or flagging the point as unverified and stopping. Accepting lower-confidence sources is a lawyer's decision.

**How can a reviewer tell where a citation came from?** Each carries a tag that must never be stripped or collapsed: `[Westlaw]`, `[CourtListener]` or the MCP tool name for research connectors, `[user provided]` for the VDR, deal-team memos or outside-counsel feedback, and `[web search — verify]` or `[model knowledge — verify]` otherwise. The skill says `verify` citations have higher fabrication risk, so they are checked first. VDR paths, Bates numbers and filenames keep their native references.

**Can it read another matter's files?** Only when `Cross-matter context` is `on`. Matter workspaces are off by default for in-house users, so practice-level context is used. If they are enabled with no active matter, Claude asks for `/corporate-legal:matter-workspace switch <slug>` or `practice-level`. It loads the active matter's `matter.md` and saves outputs under `matters/<matter-slug>/`.